**Change level** is the confirmation for the organization's default review level in Claude Code Review, the setting for how thorough pull request reviews are. An Owner or Claude Ship admin opens Organization settings > Claude Ship on claude.ai, selects a level under **Review level**, and confirms with **Change level**. All repositories then use that level, except those that have been given their own. Only reviews that start after the change run at the new level.